A connector, in Claude, is what a person sees after adding an MCP server. MCP stands for Model Context Protocol, the open standard behind Claude's connectors. The two words describe one thing from two sides: the developer builds an MCP server that exposes tools, resources, and prompts, and the person who adds that server to Claude works with it under the name "connector."